Mei, a product manager, is about to ask for help with a crash report in her team's engineering channel. Her draft message says only "can you fix this?" She assumes Claude already has the code open, since the repository is connected.

Claude Tag has no copy of the team's code when a thread starts. Claude clones the repository once someone names it in a message. Mei should therefore add the name, for instance "Reproduce and fix this crash in the mobile-app repository." Claude then clones that repository and works on its own copy. It also helps to include a stopping point in the same message, such as once a draft pull request is open and CI passes, so Claude knows when the fix is finished.